A museum audio-guide team copied the import block from one Java class into another and got a type mismatch. The first class writes exhibit captions through `client.messages()`. The new class calls `client.beta().messages()`, and the copied `MessageCreateParams` import does not belong with that call.

The cause is a duplicate name in the Claude API Java SDK. `MessageCreateParams`, the class that describes a message request, is defined in two packages, one for each client path. The import has to match the path that the code calls.

```java
// Caption class, which calls client.messages()
import com.anthropic.models.messages.MessageCreateParams;
```

```java
// New class, which calls client.beta().messages()
import com.anthropic.models.beta.messages.MessageCreateParams;
```

Because the short name is identical in both files, only the import line shows which version a class is using. The team changes that line in the new class to the `beta.messages` package.